"Which settings do I actually need to touch?" That is the question Hana, a freelance developer, asks while finishing a booking agent for a chain of yoga studios. The agent runs on Claude Managed Agents, and she wants a concrete list rather than a general impression of whether it is set up safely.

In Claude Code she runs:

```
/claude-api managed-agents-secure
```

The command compares the agent's settings with Anthropic's published security guide and produces a report in the Claude Code terminal. That report lists the settings to change, so Hana has specific items in her Claude Managed Agents configuration to work through before she hands the agent to her client.